The Orla connector for Claude has a read scope that its listing states in one line: "It reads what you can read." According to Orla, that covers accounts and balances across every rail, transactions with their dates and payees, and the user's categories. It also covers budgets together with what has been spent against them, what the space is worth right now, shared expenses and who owes whom, and the queue of payments waiting for a human signature.